When a customer pushes back on price, a shop can end up with four versions of a quote in circulation. Anthropic's Claude for Manufacturing plugin avoids that by changing one quote in place and logging each change with its reason. The same quote explains its price curve by spreading setup afresh over every quantity break, takes material prices from named purchase orders instead of standard costs, prices machine and labor time from the routing, keeps margin visible separately, and commits to a date only after comparing it with actual shop load. Requests like "price this job" reach this skill, `quote-build`.